Marco manages Claude Tag for a small accounting practice. A host that he once refused is now needed, so he wants to flip his existing rule from refusing to permitting while keeping the identifier that his notes refer to. Update Bundle Domain, a beta endpoint of the Claude API, changes a Bundle Domain, which is a rule in a Bundle that allows or blocks requests:

```
POST /v1/organizations/claude_tag/bundles/{bundle_id}/domains/{domain_id}
```

The rule keeps its identifier after the change. Any field he leaves out is unchanged, and that also holds inside `match`, the part describing which requests the rule covers. His particular edit carries an extra requirement. He is changing `action`, the field that decides between allowing and blocking, and a change of `action` must also send `ports`, `methods` and `path_patterns`. Sending the new `action` alone is not enough.